`user_profile_id`, on the Anthropic Terraform provider's `anthropic_external_key` resource, is optional in the schema but should be omitted only for your organization's own key, never for a customer's key. It holds the ID of a user profile, which represents one of your customers. A key created without a user profile ID can't be attached to a Workspace that has a user profile, and you can't add one to the key later.